**Q: Cardputer provisioned with m5-onboard. How do I open an app, and how do I get back out?**

Use the launcher menu. On an M5Stack device set up by the m5-onboard skill from Anthropic's cwc-makers plugin, a short boot log scrolls past and then the launcher appears automatically. It lists every `.py` file in `/flash/apps/`, plus the top-level `/flash/*.py` entries.

- The arrow keys, or the keyboard's trackpoint-style cursor keys, scroll through the menu.
- Enter launches the highlighted app.
- ESC returns to the launcher from inside an app.